**`hostContext`: theming fields Claude passes to an MCP App**

`hostContext` is the object Claude passes to an MCP App widget during the `connect()` handshake. Three of its fields are relevant to theming. `theme` is either `"light"` or `"dark"`. `styles.variables` holds CSS custom properties. `styles.css.fonts` contains `@font-face` rules for Anthropic Sans, served from `https://assets.claude.ai`. The object's type in the `@modelcontextprotocol/ext-apps` SDK is `McpUiHostContext`.